# Questions and answers on the Zoom plugin's preflight runbook

**What is the runbook, and when is it used?**
The "REST API 5-Minute Preflight Runbook" is the file `skills/rest-api/RUNBOOK.md` in the partner-built Zoom plugin, inside Anthropic's knowledge-work-plugins GitHub repository. Developers are meant to run through it ahead of deep debugging so that common Zoom REST API integration failures are caught fast.

**Does a skill need such a file?**
No. The runbook describes itself as a recommended operational convention. `SKILL.md` is the standard agent-skill entrypoint.

**Which requests serve as its quick probes?**
Two GET calls, each carrying a bearer token. The first validates the token's access to account context, and the second lists the current user's meetings as a quick schema check.

```bash
curl -X GET "https://api.zoom.us/v2/users/me" \
  -H "Authorization: Bearer $ZOOM_ACCESS_TOKEN"

curl -X GET "https://api.zoom.us/v2/users/me/meetings?page_size=30" \
  -H "Authorization: Bearer $ZOOM_ACCESS_TOKEN"
```

**What should those probes return?**
JSON. A success is HTTP 200, and a failure should arrive as a clear JSON error code. An HTML error page falls outside what the runbook expects.

**Authentication succeeds, yet one operation still fails. Where to look?**
At scope and resource ownership. The runbook puts both ahead of debugging the endpoint itself.

**What does it recommend for webhooks?**
If the pipeline is event-driven, webhook signatures and retry behavior should be validated. Incoming webhooks should get a quick response, with the actual processing done asynchronously.